WooCommerce Sales & CRO - Automations.app, a plugin that audits WooCommerce stores, carries a disclosure on its Claude marketplace listing. The listing states: "Results may recommend a free signup for Poptin’s own service or mention its paid plans." Someone using the plugin is therefore told in advance that Poptin's service can appear in what the plugin returns.